A library consortium's cataloguing agent reaches the Claude API through a gateway maintained by another team, and that gateway doesn't return the list of available models. Changing it is not on that team's schedule, yet saving the agent with a newer model keeps failing with `model is not supported`.

A model entry gets around this. On self-hosted Claude Managed Agents with the `anthropic` or `bedrock` provider, the server normally finds a model newer than its release in the provider's model list. A model entry, added to the server's settings, lets the server use the model without that list, whether the obstacle is a gateway in `ANTHROPIC_BASE_URL` or Bedrock list permissions.

The developer adds the entry and sets its `effort_default`, because the model can otherwise inherit an earlier model's default effort level. She then restarts the servers and saves the agent again.